**How agents load an Agent Skill: progressive disclosure**

An Agent Skill is a directory built around a `SKILL.md` file, which holds YAML frontmatter followed by Markdown instructions. Agents do not read a whole skill at once. They load it progressively and pull in more detail only as a task calls for it. The Agent Skills specification calls this progressive disclosure and describes three levels.

The first level is metadata. At startup, the agent loads the `name` and `description` fields from the frontmatter of all skills. This level costs about 100 tokens, and it is the only one that is loaded before a skill has been activated.

Instructions form the second level. Once the agent activates a skill, it loads the full `SKILL.md` body. The recommended size for these instructions is under 5000 tokens.

The third level is resources. Files such as those in `scripts/` (executable code), `references/` (additional documentation) or `assets/` (static resources) are loaded only when required.

| Level | What is loaded | When | Size |
| - | - | - | - |
| 1. Metadata | `name` and `description` | At startup, for all skills | About 100 tokens |
| 2. Instructions | The full `SKILL.md` body | When the skill is activated | Under 5000 tokens recommended |
| 3. Resources | Files in the skill directory | Only when required | As needed |

Take a skill named `pdf-processing`. Its `name` and `description` are loaded at startup. Its instructions arrive when the agent activates it, and a file in its `references/` directory is read only if the task requires that file. Skills should be structured to take advantage of this order.